**File-backed memory in Python with no hand-written loop**

You want `claude-opus-5-6` to keep notes on disk, and you would rather not shuttle tool requests and results yourself. Four steps cover it in the Anthropic Python SDK: import the class, give it a folder, hand it to the runner, and wait for the last message. The pieces are `BetaLocalFilesystemMemoryTool`, which serves the Claude API memory tool, and the beta-namespace `tool_runner`.

```python
import anthropic
from anthropic.tools import BetaLocalFilesystemMemoryTool

client = anthropic.Anthropic()
memory = BetaLocalFilesystemMemoryTool(base_path="./memory")
runner = client.beta.messages.tool_runner(
    model="claude-opus-5-6",
    max_tokens=1024,
    messages=[{"role": "user", "content": "Remember that the team demo moved to Friday."}],
    tools=[memory],
)
final_message = runner.until_done()
```